**Q: If `default_config` and a per-tool `enabled` disagree on `anthropic_beta_bedrock_agent`, the per-tool value wins, correct?**

That's correct. In the Anthropic Terraform provider's `anthropic_beta_bedrock_agent` resource (a Managed Agents agent on Amazon Bedrock, provider in public beta), `default_config` is the configuration applied to all tools in `agent_toolset_20260401`. The `bash`, `edit` and `glob` blocks under `tools.agent_toolset_20260401.configs` each have an optional Boolean, `enabled`, that sets whether the tool is enabled and available to Claude, and it overrides the `default_config` setting. To turn off the `edit` tool regardless of the toolset default, write:

```terraform
tools = [{
  agent_toolset_20260401 = {
    configs = [{ edit = { enabled = false } }]
  }
}]
```